When Claude Tag lacks a connector or repository in a channel shared with another company through Slack Connect, even though the workspace has it, look at how the bundle that carries it was attached. Anything passed down from the workspace or the **Slack** page is left out there, and so is anything a channel rule attached. Among bundles that arrive those ways, the only one Claude uses is a bundle attached specifically for Slack Connect channels.